A graduate student in marine biology, Tunde pays nothing for Claude. His lab mate, who has a paid subscription, shows him one screen that gathers all her add-ons. He assumes it is something only paying customers get and asks whether he would have to upgrade.

He would not. The screen is the Plugins page in Claude, which replaced the separate Skills, Connectors, and Plugins tabs. Anthropic's Claude changelog lists four plans on which it is available: Free, Pro, Max, and Ultra. Because Free is among them, Tunde can use the same page as a lab mate on Pro, Max, or Ultra. To reach it, he opens Claude's sidebar and selects Plugins, the item that used to be called Customize.